Before approving a wider rollout, Mei-Ling, the chief technology officer of a lending company, asks her staff a blunt question: what are engineers at other financial firms actually doing with these AI tools once they move beyond trials?

Anthropic's webinar "Claude Code for Financial Services", available on demand on claude.com, addresses that question. Its description says viewers will hear how other financial services teams are putting Claude Code and the Agent SDK into production. One of its listed takeaways is "Practical approaches other financial services engineering teams are using to accelerate development". The page presents these as approaches that viewers can apply to their own deployments. Mei-Ling has her engineering leads watch the session, note the approaches that peer teams use, and report which ones could suit the company's own Claude Code deployment.